A network monitoring tool has Claude condense raw alert text into records with a server name, an address, and a timestamp. The developer maintains a long regular expression for each field and would like to retire them.

With structured outputs on the Claude API, Claude follows a JSON Schema, and string fields can declare a built-in format. Ten formats are supported: `date-time`, `time`, `date`, `duration`, `email`, `hostname`, `uri`, `ipv4`, `ipv6`, and `uuid`. Three of them fit the alert record, and `anyOf` lets the address be either IP version:

```json
{
  "type": "object",
  "properties": {
    "server": { "type": "string", "format": "hostname" },
    "address": {
      "anyOf": [
        { "type": "string", "format": "ipv4" },
        { "type": "string", "format": "ipv6" }
      ]
    },
    "seen_at": { "type": "string", "format": "date-time" }
  },
  "required": ["server", "address", "seen_at"],
  "additionalProperties": false
}
```

Strict tool use (`strict: true` on a tool) supports the same formats. Some rules and limits differ on Claude 5.5 and earlier models.